For Claude to work with data from an event run on RainFocus, it needs a route into that platform. RainFocus Nexus contains a connectivity layer for AI agents that is secured with OAuth and set up through the Integration Suite. The layer is called MCP Profiles, and it is how the RainFocus connector in the Claude marketplace gives Claude access to event data.